While reconstructing the timeline of last month's outage, Tariq lists the certificates on a tunnel and cannot find one that he knows was retired that week. It looks as if it vanished.

An archived certificate is simply hidden by default. The Claude API's List Tunnel Certificates endpoint, `GET /v1/tunnels/{tunnel_id}/certificates`, leaves archived certificates out unless asked. The optional boolean query parameter `include_archived` defaults to false, and setting it to true adds them to the results:

```bash
curl "https://api.anthropic.com/v1/tunnels/$TUNNEL_ID/certificates?include_archived=true" \
    -H 'anthropic-version: 2026-10-21' \
    -H 'anthropic-beta: mcp-tunnels-2026-06-22' \
    -H "Authorization: Bearer $ANTHROPIC_API_KEY"
```

This endpoint is part of the Tunnels API, which is in research preview, requires the beta header shown above and may change without a deprecation period.